An art school program coordinator wants to assign her students a brief introduction to working with AI and needs to list learning outcomes on the syllabus.

"The 4D Framework," a lesson in Claude Academy's AI Fluency for Creative Work course, comes with three stated aims. Learners should be able to describe the four AI Fluency competencies (Delegation, Description, Discernment, and Diligence). They should recognize the Two Nested Loops and how both work in action. They should also understand how the course uses those loops: the inner one to articulate their own practice, the outer one to decide on AI's role in it. The lesson's video runs 12 minutes, examines each competency, and demonstrates how the four form the loops, with Description and Discernment inside the work and Delegation and Diligence around it.